Someone who wants to create an AlloyDB for PostgreSQL database, connect to it, and then interact with the database and its data can find a plugin for those tasks in the Claude plugin marketplace. That plugin is named AlloyDB, after the database it works with. The marketplace on claude.com marks the listing as Anthropic verified, and the page for it is at https://claude.com/marketplace/plugins/alloydb.